**Q: I just hooked up my first MCP server to Claude Code. How can I tell whether it actually gave Claude any tools?**

Open the `/mcp` panel in your Claude Code session. MCP (Model Context Protocol) servers give Claude Code access to outside tools, databases, and APIs, and the panel prints a tool count beside every server that is connected.

```
/mcp
```

The panel also catches a quieter problem. A server can advertise the tools capability and then expose no tools at all. Claude Code flags such servers in `/mcp`, so you can spot a connection that is up but offers Claude no tools to call.